A young father cares less about trading than about what he has put aside. Part of it is in an overnight account, part is committed for a set term, and he pays into a plan regularly. He wonders whether an assistant could show him these too.

The Scalable Capital plugin for Claude includes savings tools. For Overnight Savings, there are `get_overnight_summary` and `list_overnight_transactions`. For fixed-term accounts, there are `get_fixed_term_account` and `list_fixed_term_accounts`. For savings plans, there is `get_savings_plan_config`. He finds the plugin in the Claude marketplace on claude.com, and Claude can view his account information once he has authorised the connection to his Scalable account. The listing reminds users that AI makes mistakes.